An `slch_` ID identifies a Slack channel in the Claude Tag API (beta, Claude Enterprise only), and an `slws_` ID identifies a workspace. Either one changes when the channel or workspace is removed and set up again, and the previous ID then returns `404`. Just one other event changes such an ID: replacement, which can happen when someone sets a channel up again in claude.ai while read-only mode is off. It also leaves the old ID returning `404`.